MCPB, the format for a local MCP server packaged with its runtime, offers no manifest-level sandbox. The server process runs with full user privileges, and the build-mcpb skill in Anthropic's mcp-server-dev plugin warns that "Sandboxing is entirely your job." The skill tells developers to validate paths, refuse to escape the configured root directory (`ROOT` in its example) and allowlist spawned processes, and it points to `references/local-security.md` for details.